Each tuning round for a Claude-powered event-invitation page builder reruns the original prompt, then has a judge model compare old and new pages. The developer also leaves the original prompt's own win column empty. Now the rounds don't line up and the report breaks.

A pairwise eval used for hillclimbing (improving an app over repeated rounds) needs a fixed reference from the start. Save the baseline's outputs to disk once, for example as `baseline/ref/<id>.html`, and judge every later variant's fresh output against those frozen files. Never regenerate them, or "win rate" silently changes meaning between rounds.

The empty column needs a value too. On the baseline's own rows, write the comparative metric as its neutral value:

```text
win = 0.5
```

A primary metric that is missing on the reference variant breaks the report.